**Where's the actual answer after I return the tool result?**

*Okay, I've sent my tool's output back to the Claude Messages API. What does the last response look like, and which part do I show the user?*

The answer arrives in a `text` block inside `content`, and `stop_reason` is `"end_turn"`, which ends the tool loop. This is an example final response from `claude-opus-5-6` after a weather lookup:

```json
{
  "id": "msg_018gCsTGsXkYJVqYPxTgDHBU",
  "role": "assistant",
  "content": [{ "type": "text", "text": "Bring a windbreaker, sunglasses, and water." }],
  "model": "claude-opus-5-6",
  "stop_reason": "end_turn",
  "usage": { "input_tokens": 720, "output_tokens": 41 }
}
```

Show the `text` value to your user. Around it sit the message `id`, the `role` of `assistant`, the `model`, and a `usage` object reporting `input_tokens` and `output_tokens`.